A developer at a travel booking company compares two prompts for a Claude-powered itinerary assistant. Prompt B scores several points lower, but only in the runs launched at lunchtime. The failed cases have no output at all: the Claude API returned 429 or 529 errors, and the script marked those cases as wrong.

These are transient errors, and the eval runner (the code that sends each test case to the model and records the result) should retry them. Left unretried, 429s and 529s appear as spurious failures, and they can make one variant or one time of day look worse than it is.

The fix has two parts. Wait between attempts using backoff with jitter, meaning a randomized delay, and cap the number of attempts. An attempt that still has no scorable output after retries belongs in a separate `errors.jsonl` file, never among the graded results.